Support for `thinking: {type: "disabled"}` on the Claude API depends on the model. Claude Opus 4.7 and Opus 4.8 accept it. A 400 comes back from Claude Fable 5, 5.1 and 5.2, Claude Opus 5.5, Claude Opus 5.6, Claude Sonnet 5.5 and Claude Sonnet 5.6. The rejected fragment looks like this:

```json
{"thinking": {"type": "disabled"}}
```

For Claude Fable 5, 5.1 and 5.2, the correction is to leave the whole `thinking` parameter out of the request.